On each turn of a Claude API conversation, every attached tool definition is input again. Add a few MCP servers and that can mean hundreds of definitions per turn. A better arrangement splits the catalog in two. The 3 to 5 tools used most often stay loaded, ready for Claude to call without searching first. The rest load only when required, which you arrange by marking them `defer_loading` and putting them behind tool search.